**Changing `name` on a service account is just an in-place edit, isn't it?** Ours is `research-ci`, a federation rule points at it, and we may rename it after a reorg.

It isn't an in-place edit. With the Anthropic Terraform provider, a rename replaces the `anthropic_service_account`, and the Claude API won't archive the old account while a federation rule still targets it. Prepare for that by telling Terraform to create the replacement before it removes the original:

```hcl
resource "anthropic_service_account" "ci" {
  name        = "research-ci"
  description = "Deploys the research team's agents from CI."

  lifecycle {
    create_before_destroy = true
  }
}
```

The `lifecycle` block with `create_before_destroy = true` is what handles a rename of an account that a rule in your configuration targets.